Rafael, a platform engineer, runs a local tool server that needs a variable holding his deployment region. Started by hand, the server finds it. Started by Claude, the server comes up without it.

This is a stdio MCP server. Claude Code passes such servers its own environment, minus the variables that it strips from subprocesses. A variable is missing when the server's config entry does not set it and it is not in that passed environment.

The fix is a per-server `env` inside the server's `.mcp.json` entry:

```json
{
  "mcpServers": {
    "deploy-tools": {
      "command": "uvx",
      "args": ["deploy-tools"],
      "env": { "DEPLOY_REGION": "north" }
    }
  }
}
```

The server and variable names here are Rafael's own. Values set this way do not depend on the launch environment or on workspace trust.